A library's cataloguing tool reads donor notes and fills in a record for each book, including a required publication year. Many notes give no year. The prompt says "use null if unknown", yet on Claude Sonnet 5.6 some records show invented years, and long batches hit the token limit.

Both problems are fixed in the request. With structured outputs or strict tools on Claude Sonnet 5.6, a required value that the input lacks can lead the model to make one up or to miss the schema. A prompt instruction isn't enough. The schema itself must permit `null`, for example through an `anyOf` that includes a `{"type": "null"}` branch.

For the cut-offs, raise `max_tokens` (`maxTokens` in Java and PHP, `MaxTokens` in C# and Go). A response can consume more output tokens than it returns, so allow about twice the expected output, counting thinking.